**Q: Can we keep Claude away from anything tagged with certain Purview labels? What does that actually cover?**

Yes. List the Microsoft Purview sensitivity labels in the configuration of Claude Desktop's local Microsoft 365 connector. It checks an item's label before giving the item to Claude or changing it, and blocks listed labels on:

- **Files**: Word, Excel, PowerPoint, PDF, and MP4 in SharePoint and OneDrive, identified by extension.
- **Email**: Outlook email, including drafts. A blocked email's attachments are blocked too.
- **Attachments**: Word, Excel, PowerPoint, or PDF attachments that carry a listed label themselves, even if the email doesn't. Older `.doc`, `.xls`, and `.ppt` attachments aren't checked for their own label.

Not all files or surfaces are covered, so this shouldn't replace your own access controls.